**Q: Doesn't launch-your-agent have to wait for my API key before it can prepare the launch?**

No. The Stage step of Anthropic's launch-your-agent skill for Claude Code runs without the key. In that step Claude validates the payloads, writes the resumable launch sequence and `LAUNCH.md`, and does an `ant`/curl check. The brief, the design summary you approved at the end of the interview, already told you which credentials to get and where: the API key, plus any connector token or webhook. So you fetch those in parallel while Claude stages the Claude Managed Agents launch, and the key step comes afterwards.